**Decision guide: attribution, budget or experiment skill?**

LinkedIn Ads Optimizer – Automations.app, a plugin by Automations.app in the Claude marketplace, divides its LinkedIn Ads work among separate skills. Three of them answer different kinds of questions about numbers, and the question at hand decides which one fits.

**Campaign Manager, web analytics and the CRM need to be squared with one another.** Choose `linkedin-ads-attribution`. It reconciles LinkedIn Campaign Manager with web analytics and CRM (customer relationship management) data. The reconciliation takes in click/view windows, campaign categories, conversion deduplication and maturity.

**The concern is how money is allocated and bid.** Choose `linkedin-ads-budget-bidding`. It reviews LinkedIn Ads budgets, pacing, bid strategy, frequency and cost tradeoffs. Two conditions bound that review: the skill does not change spend, and it does not forecast unsupported outcomes.

**An idea needs to be tested.** Choose `linkedin-ads-experiments`. It designs LinkedIn Ads tests with qualified-pipeline guardrails, and the subject of a test can be audience, offer, creative, Lead Gen Forms, bidding or measurement.

Some topics touch two of these skills. Bidding is one: `linkedin-ads-budget-bidding` reviews bid strategy, while `linkedin-ads-experiments` designs a test of bidding. Measurement is another, since `linkedin-ads-attribution` reconciles data across systems and `linkedin-ads-experiments` can design a measurement test.